An audit spreadsheet for a tenant-moving service has a column called "works today", and every row says yes. The developer ran each Claude API call that his quote-building agent makes from its cloud sandbox, saw no errors, and wants to close the ticket.

That column can't settle the question. His agent runs on Claude Managed Agents (beta) with `limited` networking, and the Claude API rejects some calls from such sandboxes. Some of those errors reach sandboxes in stages, so a call that succeeds now might still need to move. Before December 14, 2026, the API also accepts many calls that it restricts.

A better audit records what each call does and which Claude organization owns its key, because those two things decide whether it fails. Affected calls move out of the sandbox, whatever today's result was.